The Claude Code dashboard in the Claude Console, at platform.claude.com/claude-code, displays these usage and spend metrics for API customers: **Lines of code accepted**, **Suggestion accept rate**, **Active users** and **Sessions** as daily counts, and **Spend**, which is daily API cost in dollars. The spend numbers are estimates intended for analytics. Actual costs appear on the Cost page.